**Q: I heard Miro's product marketing team makes Claude link every factual claim back to where it came from. Is that right?**

Yes, for Kate Hostetler's team. Hostetler, Senior Product Marketing Manager at Miro, told Anthropic in a Q&A about Claude Cowork that anything making a factual claim has to trace back to a real source. Her team requires Claude to add a link showing where each claim came from, whether that is a Slack message, a doc or a webpage. Her reasoning is that making everything checkable matters more as more people are building. The links don't replace human sign-off: she said a human still owns the final call on anything external.